**Hard limit on Claude web searches per turn: prompt or parameter?**

Parameter. In the Messages API, `max_uses` on the web search tool entry enforces a cap on the number of searches in a turn. This Python `tools` value allows five at most:

```python
tools=[{"type": "web_search_20250305", "name": "web_search", "max_uses": 5}]
```

The system prompt does a different job. It steers how inclined a model such as `claude-opus-5-6` is to search, and it works in both directions: you can encourage searching more readily or ask for direct answers where possible. Steering shifts the tendency, while `max_uses` is the enforced ceiling, and the two can be used together. Web search in Claude Managed Agents does not have `max_uses`.